**Build diary: getting a Claude smoke test to compile in C#**

The goal was a `Program.cs`, using the Anthropic C# SDK inside an existing `.csproj`, that prints the available models and sends one message.

**Attempt 1.** The build failed with `CS1024: Preprocessor directive expected`. My file opened with a `#!/usr/bin/env dotnet` shebang and a `#:package Anthropic@*` directive. Those belong to .NET file-based apps and are rejected when a `.csproj` does the compiling. I removed both, so the file now starts at its `using` statements.

**Attempt 2.** CS8803. I had declared a small record above the line that creates the client. Top-level statements, the code outside any type, must come before type declarations, so any `record`, `class` or `struct` goes at the end of the file.

**Attempt 3.** The loop `await foreach (var m in client.Models.List())` would not compile. That method hands back a `Task<ModelListPage>`, which isn't async-enumerable. Awaiting it gives a page. Looping over `page.Items` would have shown that one page, and I wanted all of them, so I used `page.Paginate()`.

**Final file.**

```csharp
using System;
using Anthropic;
using Anthropic.Models.Messages;

AnthropicClient client = new();

var page = await client.Models.List();
await foreach (var m in page.Paginate()) { Console.WriteLine(m); }

var message = await client.Messages.Create(new MessageCreateParams
{
    Model = "claude-opus-5-6",
    MaxTokens = 1024,
    Messages = [ new UserMessageParam { Content = "Hello, Claude" } ],
});
Console.WriteLine(message);

record Note(string Text);
```

The message request never needed fixing. It is the minimal form, with three properties on `MessageCreateParams`: the model as a plain string, `MaxTokens` at 1024, and a bracketed collection holding one `UserMessageParam` with string content.